**Q: Does Claude Managed Agents carry anything over between sessions automatically? My code-review agent has to relearn our team's conventions every single run.**

Not by default. A session in Claude Managed Agents can't see what the agent learned in earlier sessions, so your reviewer starts without those conventions each time.

The feature for this is a memory store, which is in public beta under the `agent-memory-2026-07-22` header. A memory store is a collection of small text documents that is scoped to your workspace and persists across sessions. Conventions saved there during one review remain available to later sessions that have the same store attached. Keep credentials, API keys and tokens out of it, because stored text is returned verbatim into future contexts.